`page.render()` in pdfjs-dist, the package of Mozilla's PDF.js, draws a PDF page onto an HTML canvas. It takes an object with `canvasContext`, the canvas's `'2d'` context, and `viewport`, which comes from `page.getViewport({ scale: 1.5 })`. The canvas height and width are set to `viewport.height` and `viewport.width` first, and the code awaits the render call's `.promise`. The PDF skill reference in anthropics/skills writes it as follows:

```javascript
const page = await pdf.getPage(1);
const viewport = page.getViewport({ scale: 1.5 });

const canvas = document.createElement('canvas');
const context = canvas.getContext('2d');
canvas.height = viewport.height;
canvas.width = viewport.width;

const renderContext = {
    canvasContext: context,
    viewport: viewport
};

await page.render(renderContext).promise;
document.body.appendChild(canvas);
```